**What is a "federation issuer"?**

*New to the organization endpoints of the Claude API. I keep seeing `FederationIssuer` in responses and I can't tell what it stands for. Is it something Anthropic runs?*

It isn't an Anthropic service. A `FederationIssuer` object is a registration of an external OIDC identity provider (IdP). By registering one, your organization records that it trusts that provider for the RFC 7523 jwt-bearer grant. As an illustration, an issuer might have the name `github-actions` and the `issuer_url` `https://token.actions.githubusercontent.com`. That URL has to match the `iss` claim in the JWT exactly.

Federation rules reference issuers. One endpoint that returns the object is Archive Federation Issuer, `POST /v1/organizations/federation_issuers/{federation_issuer_id}/archive`, which needs an OAuth access token with the `org:admin` scope.